**Test plan: which history edits survive `prefix_mismatch_behavior` set to `"error"`**

This plan is for an application that sends Claude's earlier thinking blocks back to the Messages API and sometimes alters what came before them. The expected outcomes are the results that Anthropic recorded on November 9, 2026, on Claude Opus 5.5 and Claude Fable 5.2 through the Claude API.

**Fixture.** Use adaptive thinking, `high` effort, no caching, one defined tool, `tool_choice` set to `none`, and `prefix_mismatch_behavior` set to `"error"`. For the compacted cases, enable compaction at a token threshold, which summarizes the context when it passes a trigger, and set the trigger to 50,000 tokens. Anthropic's first request held about 55,700 tokens, and its reply was a compaction block with a thinking block after it.

| Case | Conversation | Follow-up request | Recorded result |
| --- | --- | --- | --- |
| 1 | Compacted | Reply returned unchanged, plus one new user turn | Success |
| 2 | Compacted | One tool added to `tools` | 400 error |
| 3 | Compacted | System prompt reworded | 400 error |
| 4 | Not compacted | One tool added to `tools` | 400 error |
| 5 | Not compacted | System prompt reworded | 400 error |
| 6 | Not compacted | A text block removed from an earlier user turn | 400 error |

**Precondition.** Confirm that the compacted reply contains a thinking block before running cases 1 to 3. On Claude Fable 5.2, Anthropic's first large conversation produced none. It was replaced by a conversation with a harder question, a higher `max_tokens`, and custom compaction `instructions`, and only that one counted.

**Limits.** The recorded results rest on one conversation of each kind per model. Case 6 was reported only for the conversation without compaction.